# Worked Example: Connecting an MCP Server to a Claude Managed Agent

This example gives an agent in Claude Managed Agents (beta) the tools of an external MCP (Model Context Protocol) server, using cURL. It takes two requests: the agent declares the server, and the session attaches a vault, which holds the credentials for that server's URL.

```bash
HEADERS=(
  -H "Content-Type: application/json"
  -H "x-api-key: $ANTHROPIC_API_KEY"
  -H "anthropic-version: 2026-10-21"
  -H "anthropic-beta: managed-agents-2026-04-01"
)

curl -X POST https://api.anthropic.com/v1/agents \
  "${HEADERS[@]}" \
  -d '{
    "name": "MCP Agent",
    "model": "claude-opus-5-6",
    "mcp_servers": [
      { "type": "url", "name": "my-tools", "url": "https://my-mcp-server.example.com/sse" }
    ],
    "tools": [
      {
        "type": "agent_toolset_20260401",
        "default_config": { "permission_policy": { "type": "auto" } },
        "configs": [
          { "name": "web_fetch", "enabled": false },
          { "name": "web_search", "enabled": false }
        ]
      },
      { "type": "mcp_toolset", "mcp_server_name": "my-tools" }
    ]
  }'
```

The string `my-tools` appears twice. It names the server in the top-level `mcp_servers` array, and the `mcp_toolset` entry in `tools` points back to it through `mcp_server_name`. That entry shares the array with `agent_toolset_20260401`. No token appears in the server declaration, because authentication belongs in a vault.

The second request starts a session and passes the vault in `vault_ids`:

```bash
curl -X POST https://api.anthropic.com/v1/sessions \
  "${HEADERS[@]}" \
  -d '{
    "agent": "agent_abc123",
    "environment_id": "env_abc123",
    "async_tools": { "type": "enabled" },
    "vault_ids": ["vlt_abc123"]
  }'
```

Here `agent_abc123` stands for the ID returned by the first request, and `vlt_abc123` stands for a vault you have already created and filled with credentials for `https://my-mcp-server.example.com/sse`.